Two immune cell populations interest a graduate student, and he wants to know which genes differ between them. His cells came from different experimental runs, so he worries that the differences he finds will reflect the runs and not the biology. The scRNA-seq integration reference in the scvi-tools skill of Anthropic's bio-research plugin says that scVI, the unsupervised model for batch correction, provides differential expression that accounts for batch effects. He calls it on the trained model. `groupby` names the column of cell annotations, and `group1` and `group2` name the two groups to compare. The reference's example sets T cells against B cells:

```python
de_results = model.differential_expression(
    groupby="cell_type",
    group1="T cells",
    group2="B cells"
)
```

The comparison lands in `de_results`, which he can then filter down to significant genes.